Halfway through a long refactor with Claude Code, a freelance web developer decides she would rather let it continue out of sight while she begins something else. She also has a second task that she wants running in the background from the start. The Claude Code CLI has a command for each case, described alongside agent view in Anthropic's May 11, 2026 announcement. To send the session she is already in to the background, she types:

```
/bg
```

To start a new session in the background, she runs:

```
claude --bg
```

Agent view, a research preview that lists every session as running, waiting on the user, or done, is where she can then see which sessions need her.